Julian Wiffen, Chief of AI and Data Science at the data integration company Matillion, explained his company's choice of model in Anthropic's case study. "The decision to choose Claude was entirely data-driven," he said. "We tested multiple models side by side, and Claude consistently delivered the best results for both accuracy and reliability." He did not name a Claude version in that statement.